# Self-test: button wording and brand terms in Claude Platform OAuth

These five questions cover the sign-in button and the Linked billing button of Claude Platform OAuth, a Beta Service whose behavior can change and that might not be suitable for production use.

**1. A returning visitor sees "Log in with Claude" and a new visitor sees "Sign up with Claude". Is either label wrong?**

Neither is wrong. Both are listed phrases for the sign-in button, along with "Sign in with Claude" and "Continue with Claude". A developer may pick any of them.

**2. Sort these three labels by button: "Link your Claude identity", "Link your Claude organization", "Link your Claude account".**

The identity and account labels belong to the sign-in button. The organization label is the odd one out: it is the phrase for the Linked billing button.

**3. How many phrases are listed for each button?**

The sign-in button has six: the four in question 1, plus "Link your Claude account" and "Link your Claude identity". The Linked billing button has one.

**4. A button reads "Continue with Claude". Which terms say how the Claude name and logo may be used?**

That label makes it a sign-in button, so the Linked Identity Terms apply: https://www.anthropic.com/legal/linked-identity-terms.

**5. Do the same terms cover a button that reads "Link your Claude organization"?**

They do not. For the Linked billing button, the place to check is the Linked Billing Beta Terms at https://www.anthropic.com/legal/linked-billing-terms.

A useful habit for questions 2, 4 and 5 is to read the last word of any label that starts with "Link your Claude". "Account" or "identity" points to sign-in and the Linked Identity Terms, while "organization" points to Linked billing and the Linked Billing Beta Terms.